Priya runs the IT team at a logistics firm, and her OpenTelemetry collector already receives Cowork events. They show that people use tools, but not the arguments the tools received, and she needs those to debug a flaky integration for everyone at once.

Cowork monitoring, available on Team and Enterprise plans, has organization-wide **Content capture** checkboxes for this. Priya needs a role that can change **Data and privacy** settings, such as Owner. She goes to **Organization settings > Data and privacy**, opens the Cowork item under **Monitoring** (such as **Cowork and Cowork in the cloud**), selects a checkbox for each kind of content the collector should receive, here **Tool inputs**, and saves.

The checkboxes aren't available to every organization yet. If her settings don't show them, she sets content capture on each device instead by deploying `otlpContentCapture`, a managed configuration key.